A sequential-execution prompt reduces how much Claude's latest models run tool calls in parallel. These models issue independent tool calls simultaneously unless steered otherwise, and one sentence in the prompt turns that tendency down:

```text
Execute operations sequentially with brief pauses between each step to ensure stability.
```

The instruction asks for one operation at a time and gives stability as the reason. It is useful where parallel work is unwelcome, for example when concurrent bash commands bottleneck system performance.